# Daily check versus weekly report in StockPilot

StockPilot's `weekly-report` skill, published with Anthropic's Code with Claude 2026 workshop materials, has one markdown template, written for the weekly inventory report. The daily check is derived from it. The template's title names the warehouse (or "All Warehouses") and the week's date, and four headings follow: Stockouts (on_hand = 0), Low Stock (below reorder point), Open POs and Forecast Risk.

| | Daily | Weekly (Monday) |
|---|---|---|
| Contents | Low-stock list with the action taken per SKU | Per warehouse: top concerns, open POs aging past their lead time, SKUs below reorder for more than 5 business days |
| Open POs heading | Dropped | Included |
| Forecast Risk heading | Dropped | Included |
| Aging-PO check | Not done | Done |

The daily version is organized around what was done. It leads with the actions taken and ends with one summary notification.

Only the weekly version examines how long purchase orders (POs) have been open. For each open PO, the days since it was placed are compared with the supplier's `lead_time_days`. When the elapsed time exceeds the lead time, the PO is listed as aging, along with the supplier and the number of days overdue, so that ops can follow up.

Supplier performance belongs to a third report. The skill's Monthly supplier review looks at suppliers whose on-time rate slipped and at SKUs whose primary supplier may need changing.